# Design note: granting smart reports delegation through your own roles in Claude Enterprise

**Context.** Smart reports, available on Claude Enterprise plans, show how an organization uses Claude. Non-admins run them through the **Smart Reports delegated admin** permission. The first time a delegate is saved, smart reports creates a group and a custom role, both named **Smart Reports delegates**, and the role carries that permission. Editing these manually isn't recommended.

**Option.** An organization that already maintains its own roles may grant the permission through them instead of the automatic role. It is listed under **Product controls** in **Organization settings > Roles**.

**Constraints.**

- *The role grants permission only.* Adding the permission to a role isn't enough, because every person also needs a scope, meaning the groups, departments, or cost centers they may report on. An Owner, a Primary Owner, or someone in a custom role with both **Analytics** and **Identity & Access** must open **Manage access** on the smart reports page, add each person, and choose that scope.
- *The access level applies either way.* Custom roles, the automatic one included, require members to be on the **Custom roles** access level. Members who aren't appear greyed out when someone tries to add them. The level is changed in **Organization settings > Members**, or in the identity provider where it sets access levels.
- *Reusing the automatic group changes cleanup.* Removing a person in **Manage access** also takes them out of the **Smart Reports delegates** group only while the automatic role is the sole role using it. If the group is used by anything more, the person has to be removed from it by hand in **Organization settings > Groups**.